# Troubleshooting: errors from `GET /v1/organizations/spend_limits/effective`

**Symptom.** A call to List Effective Spend Limits, the Claude API endpoint that lists each member's effective spend limit and period-to-date spend, returns an error status instead of HTTP 200.

**First check: find the error code.** The endpoint's own code is located in the response body, at the path `error.details.error_code`. The HTTP status alone does not name it. This command prints the value at that path:

```bash
curl -s https://api.anthropic.com/v1/organizations/spend_limits/effective \
    -H 'anthropic-version: 2026-10-21' \
    -H "Authorization: Bearer $ANTHROPIC_API_KEY" \
  | jq '.error.details.error_code'
```

**If the value is `organization_type_not_supported`.** This is the only error code specific to the endpoint, and it comes with HTTP status 400. Check what kind of organization the request is made for. List Effective Spend Limits serves Claude Enterprise organizations only, and Claude Console organizations are not supported.

**If the failure is something else.** Like every Claude API method, this endpoint can also return the general HTTP errors, so a failed call does not always point to the organization type. Handle those failures as you would for any other Claude API request.

**Compare the request with a well-formed one.** The command above shows the two headers of the standard example call:

| Header | Value |
|---|---|
| `Authorization` | `Bearer $ANTHROPIC_API_KEY` |
| `anthropic-version` | `2026-10-21` |

In a shell, the `Authorization` header needs double quotes so that `$ANTHROPIC_API_KEY` expands to the key. Inside single quotes, the literal variable name would be sent instead.